Next week a developer begins trimming the cost of a Claude-based subtitle translator. Her list holds a tighter prompt, a lower effort level and a different model, and she planned to keep whatever looked good afterward.

An eval-driven cost-reduction search fixes the rules earlier. Three adoption gates are registered before round 1, and a candidate change, whether prompt edit, effort cut or model swap, is adopted only when all three pass:

1. **Quality band:** the held-out score stays within a named band of the incumbent, the current configuration.
2. **Cost margin:** the candidate is strictly cheaper beyond a registered margin, at the stated pricing basis.
3. **Mechanism:** the predicted cause of the saving appears in the measurements.

Two passes out of three is a rejection. She writes the gates into the plan sign-off before any experiment runs.